Charging different segments different prices can touch consumer-protection and anti-discrimination regimes, so a pricing-page A/B test deserves a question about whether both arms see the same price for the same thing and how users get assigned to arms. Switching a feature on by default for people who earlier opted out can touch consent and consumer-protection rules, so auto-enrollment deserves a question about whether existing preferences are respected. Both cases are to be flagged and routed for research, according to the trap table in `is-this-a-problem`, a product-legal skill in anthropics/claude-for-legal.